A purple status indicator in Claude Code's prompt footer marks a merged pull request, a change Anthropic made in release 2.1.23 of its agentic coding tool. An earlier release, 2.1.20, had placed a colored dot with a clickable link in that footer to report whether the current branch's pull request was approved, had changes requested, was pending or was a draft. That dot is the PR review status indicator.